**The `mcpServers` key in Claude for Desktop**

`mcpServers` is the key in `claude_desktop_config.json`, Claude for Desktop's configuration file, under which Model Context Protocol (MCP) servers are added. Every server appears under its own name and has a `command` and `args` that tell the app how to launch it. Claude for Desktop shows its MCP UI elements only when at least one server is properly configured. The example defines a server named "weather" that is launched with `java -jar`.

```json
{
  "mcpServers": {
    "weather": {
      "command": "java",
      "args": [
        "-jar",
        "/ABSOLUTE/PATH/TO/PARENT/FOLDER/weather/build/libs/weather-all.jar"
      ]
    }
  }
}
```